No **Connect tokens** section on the page of a Claude Enterprise MCP tunnel, or a **Beta** badge or **Beta token** showing there, sends a leak response to the research preview tunnel procedure as its starting point. That is examined before anything else. Next comes the question of how far the exposure might reach. Possible exposure of both kinds of token (setup and connect), or of anything further, for example a host, stored keys or an Owner's account, means checking when to respond to a compromise.